The only administrator at a small architecture firm, David has begun writing JavaScript whose whole job is to turn away every code-running add-on that staff install in Claude Code.

He can stop. Those add-ons are mods, and keeping every user's mod out takes no custom mod, only the built-in guard's `allowManagedModsOnly` option in managed settings:

```json
{
  "pluginConfigs": {
    "cc-plugin-sec-default@builtin": {
      "options": { "allowManagedModsOnly": true }
    }
  }
}
```

The built-in guard is a policy mod that Claude Code loads ahead of users' mods. With the option set, it refuses them, while the organization's mods and built-in mods keep running. Claude Code ignores the option in user, project, local and `--settings` files.

A policy mod of the firm's own makes sense for two other goals: allowing some users' mods while refusing others, or recording what mods do.